Field technicians use a company's React Native app to show equipment to remote experts over Zoom video. They move through patchy coverage and plug in headsets mid-call, and the app's developer wants the on-screen participant list to stay correct.

Three rules in the Zoom plugin's Video SDK React Native preflight runbook (anthropics/knowledge-work-plugins repository) apply, under "Confirm Event/State Handling". Participant state should be keyed by user/session IDs. Subscribe and unsubscribe transitions should be reconciled for video, audio and share streams. Reconnect and device-change events should be treated as first-class state transitions.

For this app, a dropped connection that returns is a reconnect event and a new headset is a device change, so each gets handled as a real change of state. Each technician's record is stored under its ID.